An administrator who wants to push a setting to the third-party (3P) deployment of Claude Desktop has three places to put it. The value can come back from a bootstrap server, live in the local configuration file, or be part of an MDM profile. What travels by these routes is a managed-configuration key, the unit that controls Claude Desktop on 3P. Exceptions are marked per key: where a key's entry carries a label stating something different, that label overrides the default of all three routes.